**Q: Say I have several Agent Skills in my project. How does the agent pick which one to use? Does it judge from the instructions I wrote?**

It decides from the `description` field in each skill's `SKILL.md` frontmatter, the block between `---` lines at the top of the file. That field tells the agent when to use the skill, and it is how the agent decides whether to activate it. The instructions in the body load only once the skill activates.

Here is the description of a dice-rolling skill:

```markdown
description: Roll dice using a random number generator. Use when asked to roll a die (d6, d20, etc.), roll dice, or generate a random dice roll.
```

A request such as "Roll a d20" matches that text, so the agent activates the skill.